**`status_ended` for a paused run**

`workflow_run.status_ended` can arrive directly from a pause. In Claude Managed Agents (beta), a dynamic workflow run that ends while paused gets this event with no `status_running` before it, so clients should treat the run's end as the end of its pause too. One way this happens is a timeout. A pause might not stop the run's lifetime from passing, and a run that stays paused can end with `timeout_error`.